**Q: Our identity provider tried to deactivate a departing employee over SCIM, and Claude for Government rejected the request. I thought directory deactivations always went through.**

Some do not. SCIM provisioning is the directory sync between your identity provider and Claude for Government, and release 2026.09.16.1 changed it in two ways. First, it began rejecting requests to deactivate an organization's primary owner or a tenant's last admin. For such a person, transfer ownership or add another admin, and then deactivate them. Second, it began returning an error when an identity provider deactivates, or changes the email address of, a member who is not yet linked to their directory entry. That error says what to do first, so read the response that your identity provider received.